# Postmortem: our verifier passed for a month while remembering nothing

**Background.** We run a scheduled job against our Access Transparency transparency log on Claude Platform. The log is a beta feature, read through the Compliance API, that lets a customer use signed checkpoints and Merkle proofs to detect removal or alteration of committed events. A checkpoint is the operator's signed commitment, through a Merkle tree hash, to all entries so far.

**What happened.** After a migration, the job wrote its last verified checkpoint to scratch storage that was wiped between runs. Every run found no predecessor, checked the newest checkpoint's signature, and reported success.

**What those runs established.** Each signature came from a key in Anthropic's published key fingerprints, so each checkpoint did originate from Anthropic's log.

**What they skipped.** No run verified a consistency proof, which shows that a newer checkpoint extends a saved one purely by appending. That check is the one that fails if a committed event is deleted or rewritten, or if the history served today differs from the history served earlier. It also rules out insertions into history already verified.

**Root cause.** We overlooked a condition of the technique, which Certificate Transparency and the Go module checksum database share. Tampering with an entry is sure to be noticed by a verifier who kept a checkpoint covering it, and we had kept none.

**Actions.**
- Store checkpoints durably.
- Report a missing predecessor as an error after the first run.
- Note in the job's description that beta endpoints and response shapes can change, and that the log is informational, with no design or certification for any security, privacy or regulatory requirement. Its fit with our obligations is our own judgment.